A smart-home hub maker wants its review tool to pin the five most worrying comments to the top of each merge request. The developer's workaround counts alarming words such as "crash" and "leak" in the reviewer's text, and the resulting order is close to random.

Claude Opus 4.8 can supply the ranking data itself. The recommended code-review prompt for this model first asks for every issue with no filtering, then closes with:

```text
Your goal here is coverage: it is better to surface a finding that later gets filtered out than to silently drop a real bug. For each finding, include your confidence level and an estimated severity so a downstream filter can rank them.
```

The first sentence settles the trade-off in favor of reporting. The second attaches two labels to every finding, confidence and estimated severity, so the developer's filter can sort on those labels and drop the word counting.